A karaoke app's lyric-timing helper will write its Claude data to a bucket the company owns. That bucket got an encryption key when it was set up, so the developer reasons that handing the same key to Anthropic saves creating another.

Claude Platform calls for two separate keys when a workspace combines customer-owned storage with a customer-managed key (CMEK), and the same key must not fill both jobs. The bucket's key is created along with the bucket and roles, and it encrypts the bucket. The customer-managed key is created in the organization's key management service (AWS KMS, Google Cloud KMS, or Azure Key Vault), encrypts the data, and is the key attached to the workspace.

So the developer leaves the bucket's key where it is, creates a second key, and registers it with Anthropic. An Organization Admin attaches that second key, permanently.